**Standing guidance for known tasks and repeated trouble**

After several runs you may notice the same clear set of problems returning, or you may know beforehand which jobs the agent will do. Explicit tips and instructions address both cases. You may also want each batch action (multiple calls that Claude issues in a single turn) to close with a view of the screen, which a line like this requests:

```text
End each group of actions with a screenshot so you can verify the result before continuing.
```

All of this guidance belongs in the system prompt of the Claude API computer use request.